**Two things named "hooks" in Claude Code**

Amara, a platform engineer, has a shell command in her Claude Code settings file that runs on an event. A colleague asks her to review "a new hook" and sends over a TypeScript function. She can't see where in the settings file it would go.

They are using one word for two mechanisms, and Claude Code does call both of them hooks. Amara's kind is a settings hook: a shell command, HTTP request, or prompt that is configured in a settings file and runs on events. Her colleague's kind belongs to a mod, a plugin made of JavaScript or TypeScript event handlers. A mod's hooks are functions that run inside Claude Code, so this one lives in the mod's code and not in her settings file. Saying "settings hook" or "mod hook" in the review removes the confusion.